# Connection errors in Claude Desktop SSH remote sessions

An SSH remote session in Claude Desktop connects from the user's device to a host over SSH. When the session fails, the user sees an error card. Diagnosis starts from the title of that card or from the text under **View details** on it. Earlier versions of Claude Desktop can word a message differently, so the match may not be exact.

Three things can each stop a connection: the organization's host allowlist, the host's key, and the device's SSH client.

**The allowlist.** "Your organization doesn't allow this SSH connection" means that the device's `sshHostAllowlist` setting is unset, is empty, or has no entry for the host or one of its jump hosts. The card's details say which case applies. The connection test and the "Couldn't connect to" card phrase this error as "Your organization's settings don't allow this connection".

**The host's key.** "SSH host key verification failed" has two causes: the key has changed, or it is absent from the device's `~/.ssh/known_hosts` and wasn't trusted in the app. The usual fix is to connect from a terminal on the device, check and record the current key, and retry.

**The SSH client.** "Host needs the OpenSSH client" appears when the app's built-in client made the connection but the host requires the device's OpenSSH client. The card states the cause, for example "Claude's built-in SSH can't connect through a jump host (ProxyJump)".

A further card, "SSH to this device isn't available", appears when the host resolves to the device itself (`localhost`, `127.0.0.1`, or a tunnel or port forward that ends on the device) while `allowedWorkspaceFolders` restricts workspace folders. The user can pick a different host, or work in a local session unless `disableDesktopLocalSessions` turns those off.